**Timeline: three checkpoints in the last two phases of oncall-setup**

The oncall-setup skill belongs to Anthropic's oncall-kit GitHub repository, a reference implementation that is not maintained. Its final phases are Phase 3 (Validate), which aims to prove the drafted triage playbooks on incidents they weren't built from, and Phase 4 (Install), which aims to turn the on-call on, narrowest first.

**During Phase 3: the replay.** For every held-out incident, the skill limits Claude to the triggering alert or first message. Claude runs the `triage` skill as if live, in read-only fashion, and writes the diagnosis it would have posted. Where a holdout ran long, Claude also writes the >30-minute update, and that update is graded against triage step 6a's story-so-far spec.

**At the start of Phase 4: the connectivity proof.** Someone asks, from the Slack channel itself:

```
@Claude what can you access from this channel?
```

Claude is then asked to read back `ONCALL.md`, the team's policy file. An unreadable repo halts setup, since pasting routines (the channel's standing work) against a repo the channel can't reach fails silently. A pass clears the "channel connectivity: unverified" gap recorded in `STACK.md`, the file that binds capabilities to connected tools.

**After the routines are pasted: the registry.** Claude creates or updates a channel canvas titled "Standing work in this channel", using a pinned message where canvases aren't available. Each routine appears with its name, its schedule, a one-line purpose, whether it is live or in shadow, and the date it last changed. The skill has Claude keep this list current whenever standing work changes, so newcomers to the channel can tell what is running.